**Q: I already have my repos cloned in a folder under my home directory. Can I point the Claude Code self-hosted runner's `--base-dir` there to save cloning?**

A: Don't. The runner treats anything at `<base-dir>/<repo-owner>/<repo>` as its own clone, and it can reset that checkout and overwrite or delete files in it. Give it a directory dedicated to the runner, never your home directory or a folder of your own clones.

The `--base-dir` flag of `claude self-hosted-runner` takes an absolute path that the runner can write to or create. You needn't make the directory beforehand: the runner creates it at startup, then checks out repositories and makes per-session directories beneath it. This applies to Claude Code self-hosted environments, in public beta on Team and Enterprise plans.